`group_type` is a query parameter of Claude's Rate Limits API, in the Admin API, that restricts the list to one type of rate limit group. Its values are the ones that appear in `type` on the `group` object. That object is present on every entry and always has both `type` and `id`, as in this model group:

```json
{
  "type": "model_group",
  "id": "rlg_01Kd5wMv8nSq2LcXy6tRfJ4b",
  "display_name": "Claude Opus 4.x"
}
```